**Need `priority` to be only low, normal, or urgent in Claude's JSON. We used to prefill `{"priority": "` for this. What now?**

Use structured outputs, set through `output_config.format` in the Messages API request. They make Claude's response follow a JSON schema, which replaces a prefill (starter text in a final `assistant` message) that was there to get schema-following JSON. End `messages` with a `user` message, and put an `enum` on `priority` in the schema with your three values. The `enum` limits the value to those fixed options.

One exception applies: on Claude 5.5 and earlier models, capitalization isn't covered by that limit, so compare the value without regard to case there. Don't keep the prefill as a backup. Claude 4.5 and earlier models return a 400 error for the combination, and all other models reject a prefill anyway.